**Speeda connector: industry, report and insight tools**

Speeda's connector in Claude's marketplace includes six tools for industry research, reports and insights:

- `get_industry`
- `get_industry_report`
- `get_industry_segments`
- `fetch_insights`
- `fetch_single_insight`
- `fetch_single_report`

The three industry tools use the `get_` prefix, while the insight tools and the single-report tool use `fetch_`. Analyst-written industry and trend reports and expert insights are both among the content that the Speeda listing says the connector makes accessible.